Someone on a city library's staff notices a wrong instruction and interrupts the Claude Managed Agents (beta) session that is writing blurbs for thousands of titles. Activity stops, and the job tracker files the batch under "finished".

The tracker is mistaken. The blurbs were being produced by a dynamic workflow run, and the interrupt paused that run without ending it. A paused run is still open, and the session's work isn't done while it stays paused. The session can sit idle all the same, since a paused run doesn't keep it `running`.

A run belongs in the tracker's open set from `workflow_run.created` until its `workflow_run.status_ended` arrives. If the staff member wants the batch abandoned, the client can ask the agent to stop the run; a run that the agent stops ends with `result.type` of `stopped`.